If two requests change the Plugins of one Claude Tag Bundle, the later request is the one that prevails over the earlier. That ordering rule applies to the call that replaces a Bundle's Plugins in Anthropic's beta organization API, `POST /v1/organizations/claude_tag/bundles/{bundle_id}/plugins`, whose name is Update Bundle Plugins.